**Q: I'm fairly new to Dart and keep worrying that my bug fixes will break something else. Does the Dart and Flutter plugin for Claude have anything that helps me write tests?**

It does. The Dart and Flutter plugin for Claude includes a skill named dart-add-unit-test, which writes and organizes unit tests for functions, methods and classes. Those tests use `package:test`. The skill is meant for two situations: creating new logic and fixing bugs. In both cases its stated aim is to ensure that code "remains correct and regression-free." A bug fix that might break other behavior falls under the second situation, so dart-add-unit-test is the skill that matches this concern.